Is the job a lengthy task that proceeds asynchronously, or does it need a hand-written loop with control over each step? The answer decides between Anthropic's two ways to build with Claude. Long-running and asynchronous work points to the configurable, ready-made harness hosted in managed infrastructure, named Claude Managed Agents and currently in beta. Fine-grained control and a custom agent loop point to prompting the model directly, which is what the Messages API provides.